External sharing is a setting that an owner controls on Claude Team and Enterprise plans, and it governs whether "Anyone with the link" is available for artifacts. It has no effect on links made with "Share & copy link," the option shown on legacy artifacts (artifacts made in a chat). People outside your organization can't open one of those links, whether External sharing is switched on or off.